**Q: Where in the Claude Console do I look up how much fast mode traffic we're allowed? I've only ever tracked our regular limits.**

Open the Rate limits page in the Claude Console, which shows your organization's fast mode rate limits. Your regular numbers don't describe them, because fast mode (requests sent with `speed: "fast"` for faster output) has a dedicated rate limit, separate from the standard ones.

When you go over that dedicated limit, the API responds with a `429` error. The response carries a `retry-after` header telling you when capacity is available. One platform is an exception: on Claude Models on Google Cloud (Google managed), Google Cloud manages rate limits and quotas.